# Worked Example: Following Subagents Remotely in Claude Code 2.1.251

A developer works in VS Code with Claude Code 2.1.251 and wants to follow the session from claude.ai/code.

**Turning on Remote Control.** She runs `/remote-control`, the command that switches Remote Control on or off. In this version the VS Code extension replaced its Remote Control banner with a pill in the footer. The pill is shown while Remote Control is on or has failed, and it opens the session on claude.ai/code.

**Watching two subagents.** The session starts two subagents, which are workers inside the session. One runs in the background, the default, and her Remote Control client shows only its status. The other runs in the foreground, and its tool calls and results stream live to the client. That live streaming was new in 2.1.251.

**Working out which model each one uses.** She has set `CLAUDE_CODE_SUBAGENT_MODEL`. The first subagent's agent definition has no `model:` field and no model was named at spawn time, so it gets the model from the variable. The second has a `model:` in its definition, and that value wins. Version 2.1.251 made the variable a default, with the agent definition and an explicit per-spawn model both ranking above it.

**Returning to a background session.** Later, in a terminal, she tries `--resume` on a different session that is still running in the background. The message gives her the exact command:

```
claude attach <id>
```

She also finds `attach` in `claude --help`, where this release listed it together with `logs`, `stop`, `respawn`, and `rm`.